Four commits in a local-session record plus three in a remote-session record make seven commits for that developer's day. Arithmetic like this is needed with the Claude Code Analytics API because records are split by dimension values, one combination per record, and a single user or API key may own several of them on the same date. Per-person or per-key daily totals come from collecting the records that share the same `actor` value, the field identifying who performed the actions, and summing their metrics.